**Can a self-hosted Claude Managed Agents session clone from any Git server?**

I figured a valid URL and token would be all it takes.

**Answer:** Those aren't enough, because sessions can use only the Git hosts that you allow. In your self-hosted server's settings file, list the hosts under `git.allowed_hostnames` and the branches that agents can push to under `git.allowed_push_refs`:

```yaml
git:
  allowed_hostnames:
    - github.com
  allowed_push_refs:
    - refs/heads/agent/
```

This configuration lets agents clone from `github.com` and push to branches under `agent/`. After editing the settings file, apply the change. Hosts on a private address or with a private certificate authority need extra setup before you apply it.